**Q: Great news, our MCP server is now in an Anthropic directory! Does that make us an Anthropic partner in some formal sense, and can we start using the Anthropic name and trademarks?**

Congratulations on the listing, but the answer is no on both counts. The Anthropic Software Directory Terms say that having your MCP server, or any other software, included in one or more Anthropic directories does not create a partnership, employment, or agency relationship between you and Anthropic. Your company's formal relationship to Anthropic is none of those three as a result of being listed. Inclusion also grants you no rights to use Anthropic's name, trademarks, or intellectual property.